**The Invoices section in Claude's billing settings**

The Invoices section lists the invoices for a Claude Pro, Max, or Ultra plan purchased on the web. To reach it, click your initials or name in the lower left corner, select "Settings" from the menu, and go to Settings > Billing. Each invoice in the section has a "View" button next to it, and clicking that button opens the invoice.